**Is a Helm rollback safe after replacing a leaked MCP tunnel token?**

*We moved our Claude Enterprise MCP tunnel to a new connect token Secret after a leak. My habit when a release misbehaves is to roll back to the previous revision. Any reason not to?*

Yes, and it depends on what that revision names. The Helm value `tunnel.connectTokenSecret` holds the name of the Kubernetes Secret with the tunnel's connect token, and the old Secret contains the leaked token. After the switch, don't roll back to any revision that names the old Secret, and don't set `tunnel.connectTokenSecret` to the old name by hand. Check that value in a revision before you return to it. The old Secret is meant to be deleted once you confirm that the pods read only the new one.